**The first paid call in a Claude app eval**

The first paid call is the earliest request in an eval project that spends tokens, and a small pilot run counts as one. When building an eval (test inputs, a runner and a grader) for a Claude-powered application, that call has two preconditions. Open design questions, such as the wording of the grading rubric, must be closed. The person who owns the eval must also have given an explicit OK. Moving quietly from discussing the rubric to reporting a finished run costs trust faster than it costs tokens.